An organization may push Claude Code policy to Windows machines and then find that Code sessions running in a WSL 2 distribution through Claude Code Desktop ignore it. The cause is location: such a session's process runs inside Linux and looks up managed settings along the WSL discovery path, which by default reads only `/etc/claude-code`. To make WSL sessions follow the same rules as sessions on the Windows host, an administrator sets `wslInheritsWindowsSettings: true` in the HKLM registry policy or in the managed file under `C:\Program Files\ClaudeCode`.